**Software that decides its own steps**

Picture a program that is handed a task such as finding and fixing bugs in existing code. It works out the steps for itself, then invokes tools to look at files, execute commands, or change the code until the task is complete. An application that behaves like this, planning on its own and calling tools, is what the Claude Agent SDK calls an agent.